The database migration in a self-hosted Claude Managed Agents upgrade can't be reversed, so the rollback method depends on how the old release (the one you ran before the upgrade) treats the migrated database.

| Method | Use it when the old release | Result for the database |
| --- | --- | --- |
| Redeploy the old release | Accepts the migrated database | Every record is kept |
| Restore your backup | Refuses the migrated database | Everything written since the backup started is lost |